**I marked an automatic control as Completed on the Security posture page, yet the Compliance API endpoint still returns `failed` for it. Shouldn't Completed always mean passed?**

Not in this case. For an automatic control, whose current value is checked against the recommended value, the Compliance API's Security posture endpoint reports `failed` when the control is attested as Completed (`completed`) while its check fails. Your statement that the control is in place doesn't override a failing check in that response.

This is an exception to the general definition, under which a Completed attestation in effect counts toward `passed`. The claude.ai page, the endpoint, and the Activity Feed do not always show the same thing, so expect that the `rating` you get back may differ from what you see on the page.